**`--server <name>` in the MCP Inspector**

`--server <name>` picks one named server out of a `--catalog` or `--config` file, but only the CLI client of the Model Context Protocol (MCP) Inspector actually selects with it. The web client accepts the flag, ignores it with a note, and lists every server. The TUI does not define it, so passing it gives an unknown-option error; there you choose a server interactively.

```bash
mcp-inspector --cli --config ./mcp.json --server my-server --method tools/list
```